**After a restart, one name works and another doesn't**

Yuki, a frontend developer, restarted Claude Code and resumed her session. Claude can still message the helper named `a11y-check`, but not the older one named `css-audit`.

Both are subagents, assistants with their own context windows, and the difference is when they were named. Names that Claude gave from the main conversation since its last compaction (the step that shrinks the conversation to free context) survive a restart. A name from before that compaction doesn't. `css-audit` was named before it, so Yuki gives Claude that subagent's agent ID instead.

Before Claude Code v2.1.299, no name survived a restart, and a send by name was refused even when the agent ID still worked. These rules don't cover subagents launched as agent team teammates, which have their own limitations.